A rail operator's Java service manages which GitHub repositories Claude can edit and which it can only view. To keep payloads small, it sends just the group that a user changed, and some saves bounce.

In the Claude Tag API (beta, Claude Enterprise organizations only), a Bundle keeps repository access in two lists:

- `repositories` is the write access list (C#, Go: `Repositories`).
- `read_only_repositories` is the read-only list (Java, PHP: `readOnlyRepositories`; C#, Go: `ReadOnlyRepositories`).

An update carrying one list gets a `400` when an added entry would change access that the Bundle already grants. An entry counts as added if it isn't in the same list in a current read. To move a repository from one access level to the other, the Java service has to send `repositories` and `readOnlyRepositories` in the same update.